`last_miss_at`, `last_miss_cause`, and `miss_causes` describe cache misses in the `prompt_cache` object of Claude Code's status line JSON. `last_miss_at` is the time of the last miss in epoch seconds, or `null` while the session has no misses. `last_miss_cause` holds what Claude Code identified as the likely cause of that miss. `miss_causes` counts the session's diagnosed misses, keyed by the same cause names. The two cause fields require Claude Code v2.1.260 or later; the object itself requires v2.1.251.